The maintainer of a game engine project has a house style for commit messages and pull request descriptions. She has been manually editing the credit lines that Claude Code adds before each merge.

The `attribution` setting customizes what Claude Code adds to commits and pull requests, through three keys:

- `attribution.commit` changes or hides the trailer added to commits.
- `attribution.pr` changes or hides the attribution line in pull request descriptions.
- `attribution.sessionUrl` omits the claude.ai session link from cloud and Remote Control commits.

All of them can go in any settings file: `~/.claude/settings.json` for the user, `.claude/settings.json` for the project, `.claude/settings.local.json` for local settings, or the managed settings an organization deploys. Since the style belongs to her repository, she sets the keys in its `.claude/settings.json`.